Clicking through answers without engaging with the material was the behavior behind a disappointing classroom result at Syracuse University. Experts at the university's School of Education explained that the multiple-choice format did not test recall, and the students who practiced with it had finished only marginally above average. The exam in question, described in Anthropic's case study on Syracuse's Claude deployment, was the first practice exam built by Jeff Rubin for his class.